**Tool is enabled, yet Claude answered without fetching anything**

*Added `web_fetch` to my Messages API request, asked `claude-opus-5-6` "What are best practices for REST API design?", got an answer with zero fetches. Bug?*

That is the expected behavior. The web fetch tool retrieves content from specific webpages and PDF documents, and `claude-opus-5-6`, like the other supported models, leaves it unused for general-knowledge or open-ended questions that don't reference a particular page. Your REST API question points at no document, so Claude answers it directly. To get a fetch, direct the request at something specific: include the URL in your message, as in "Summarize this article: `<url>`", or name a particular resource with the web search tool also enabled so Claude can find it.